**How many skills can one MCP server give Claude?**

One hundred skills is the most that a single MCP server should offer to Claude Code or to chats in Claude, and its listing of those skills has to fit in 512 KiB. A developer planning 120 skills on one server would be over the count, while a smaller catalog could still break the size cap. These two numbers make up the list limit of Skills over MCP, which governs what the server returns from `skills/list` under the MCP Skills extension.